You belong to several Claude Platform workspaces and want to see a different one in the Claude Console. Start by going to a page that belongs to a workspace, for example the Files page (`platform.claude.com/files`). On pages of that kind, the sidebar offers the control that changes which workspace you are in, and it is called the workspace picker.